**Q: I never remember slash commands. I figured I could just describe what I want to the SearchFit SEO plugin in ordinary English and it would work out the rest. True?**

True. Alongside slash commands such as `/seo-check` and `/generate-schema`, the SearchFit SEO plugin for Claude Code accepts natural-language requests. Its marketplace listing gives two examples: "audit example.com for SEO issues" and "create a content strategy for my blog". When you phrase a request like that, the relevant skills activate automatically. The plugin has 11 of these auto-activating skills, including SEO audit and content strategy, so you don't need to name a skill or recall a command to trigger one.